A routing at the current revision turns a design model into a cross-check instead of the basis for a price. That is why the Claude for Manufacturing quoting chain pulls cost history and routings at step 6 and only then reaches the design step at step 7, which may be skipped. The estimator's design confirmation, Gate 3, cannot be skipped, and a repeat part is held there too for review of its routing and tolerances. Both rules are set out in the `rfq-to-quote` skill.